**Every connector has the same name in the report**

Lena, an analyst at a recruiting firm, ranks the tools approved in Cowork and finds one entry, `mcp_tool`, at the top in place of the connectors she expected to see listed.

This is how Cowork's OpenTelemetry monitoring (Team and Enterprise plans; Claude desktop app 1.1.4173 or later for sessions on a user's computer) labels them. On the `tool_decision` event, logged when a tool permission decision is made, `tool_name` records a tool from an MCP (Model Context Protocol) server, such as a connector, as the literal `mcp_tool`. The exception is an MCP tool that replaces a built-in tool such as `Bash` and takes that tool's name.

To separate the two kinds, Lena uses `tool_source`: `"builtin"` marks a built-in tool, while `"mcp"` or `"sdk_host_builtin_mcp"` marks a tool from an MCP server.